Aiko checks on a long coding job from her phone between meetings. Permission requests always wait for her, but once a dialog offering a choice of model had vanished by the time she looked.

Claude Code's Remote Control forwards dialogs from the local session to claude.ai/code and the Claude mobile app, and they don't all last equally long. Forwarded permission prompts and `AskUserQuestion` questions stay open until she answers them. Some other forwarded dialogs, such as the model-choice prompt shown after a safety refusal, close after five minutes by default. Claude Code then continues with the dialog's no-action default.

Since her meetings run longer than five minutes, the `dialogExpiry` setting is what she needs: it adjusts the deadline or disables it. This requires Claude Code v2.1.224 or later.